If `us-east` is down and `eu-west` answers `"healthy"`, the Python loop below never calls `check_health` for `apac`. Claude can write code like this with the Claude API's programmatic tool calling, which runs tool calls from a code execution container, requires `code_execution_20260120` or later, and works on supported models such as `claude-opus-5-6`. Leaving the loop with `break` once the goal is met is the early termination pattern.

```python
for endpoint in ["us-east", "eu-west", "apac"]:
    status = await check_health({"endpoint": endpoint})
    if status == "healthy":
        print(f"Found healthy endpoint: {endpoint}")
        break
```